The `tools` array of a Claude Messages API request carries `use_cache` inside the web fetch entry, next to `type` and `name`. With the value `false`, the tool bypasses its cache and fetches fresh content:

```json
{
  "tools": [
    {
      "type": "web_fetch_20260309",
      "name": "web_fetch",
      "use_cache": false
    }
  ]
}
```

The `type` must be `web_fetch_20260309` or later, which includes `web_fetch_20260318`. Bypassing the cache increases latency, so this entry suits explicit requests for fresh content and rapidly changing sources. Microsoft Foundry deployments hosted on Azure cannot use it.